eDiscovery, short for electronic discovery, is one of two uses that the Compliance API session endpoints support: they supply content for eDiscovery exports. The other use is data loss prevention (DLP) enforcement. What the endpoints return to a Claude Enterprise organization is a transcript per session. A session is a single conversation with Claude, and the transcript is its sequence of user prompts, assistant responses, and tool calls and results.